For her telehealth company, Anneke has two things to deliver this quarter: web endpoints through which partner clinics can exchange patient data, and checks that catch malformed clinical records on the way in. She has built many general web services, and she has been adapting an old template that knows nothing about healthcare conventions.

Both deliverables match what the FHIR Developer agent skill gives Claude Code. For HL7 FHIR R4, a standard for healthcare data exchange, the skill provides RESTful API patterns, which bear on her endpoints, and validation implementation patterns, which bear on her incoming checks. Anneke installs it from a Claude Code session:

```
/plugin marketplace add anthropics/healthcare
/plugin install fhir-developer@healthcare
```

After that, she can ask Claude Code to help build a FHIR-compliant REST API and implement the clinical data validation.